At a climbing gym, an agent rebuilds the class timetable each week, and the Go service around it keeps its own counters for tokens, searches and elapsed time so that it can write one summary row per job. Claude Managed Agents (beta) already keeps those totals on the session object.

The `usage` field, spelled `Usage` in Go and C#, accumulates token counts, server tool use, active time and the tracked list cost for the whole session. To read the latest totals, the service waits until the session's `status` is `idle` and then fetches the session. An abridged result looks like this:

```json
{
  "id": "sesn_01...",
  "status": "idle",
  "usage": {
    "input_tokens": 5000,
    "output_tokens": 3200,
    "active_seconds": 342.5,
    "list_cost": { "amount": "187", "currency": "USD" }
  }
}
```

The `amount` is in cents, so this job's list cost is $1.87.